Yuki, head of sales at a logistics company, has noticed that the total of deals in progress is smaller than it was, and no single report explains the drop. Finding the cause will take several rounds of looking at the data.

For this kind of question, the Windsor.ai for CRM plugin in the Claude marketplace includes an agent named `crm-analyst`, described as a "CRM analyst for Windsor.ai." CRM stands for customer relationship management, the system that holds contacts and deals. The agent is meant for multi-step work, and diagnosing why the pipeline shrank is one of the examples in its description, so Yuki's problem matches it directly. It works across HubSpot, Salesforce, Pipedrive, GoHighLevel, Zoho CRM and ActiveCampaign, and it is the only agent in the plugin.